**What lets Claude take a write action through the remote Microsoft 365 connector**

Whether Claude can write to Microsoft 365 for a given person in Claude Desktop on 3P depends on an approval in Microsoft Entra. Each write action has a matching write scope, a Microsoft Graph permission like `Calendars.ReadWrite`, and that scope must be approved for the person on Anthropic's connector app. Administrators looking for the app open **Enterprise applications** in the Entra admin center, where it appears as **M365 MCP Server for Claude**.